How fast a team should respond to an incident depends on what broke and how many users feel it. A full service outage affecting all users calls for an immediate, all-hands response and is rated SEV1. A degraded major feature affecting many users gets a response within 15 minutes as SEV2. A minor feature issue affecting some users, SEV3, is handled within 1 hour, while a cosmetic or low-impact issue, SEV4, waits until the next business day. These levels come from the incident-response skill in Anthropic's Engineering plugin.